The "Equity Research Initiation Report Template" is a file in Anthropic's GitHub repository anthropics/financial-services. It sits at `assets/report-template.md` inside the initiating-coverage skill, which belongs to the equity-research vertical plugin. Vertical plugins in that repository bundle skills, slash commands and data connectors by financial-services vertical. The template provides the structure for creating a comprehensive equity research initiation report and is meant to serve as a guide when the final report document is constructed.